An agent on Claude Managed Agents (beta) needs a stricter system prompt, and a developer is tempted to create a second agent. The better move is to update the first one, which bumps its version whenever the update alters the configuration. If the agent is synced from a file with `ant apply`, the edit goes in that file, as changes from elsewhere stop the next sync from running. For any other agent, the call is `POST /v1/agents/{id}`.